An engineering manager at a travel-booking company has two requests for the platform developer. She wants to know how widely her engineers have taken up Anthropic's coding tool, which she currently measures with a monthly survey. She also wants a cap on the throughput of an experimental itinerary bot that has its own workspace.

Claude Platform handles these with two separate APIs. The Claude Code Analytics API monitors developer productivity and Claude Code adoption, so it addresses the question behind the survey.

The Rate Limits API addresses the second request. It reads the rate limits configured for the organization and its workspaces, and it sets workspace rate limits. The read endpoints are `GET /v1/organizations/rate_limits` for the organization and `GET /v1/organizations/workspaces/{workspace_id}/rate_limits` for one workspace. The developer reads the bot workspace's current limits, then sets a limit for that workspace through the Rate Limits API.